**Q: Which flag turns off `AGENTS.md` loading in a Claude Managed Agents cloud environment? I can't find it.**

There isn't one. In a cloud environment on Claude Managed Agents (beta), reading a file with the built-in `read` tool can also load `CLAUDE.md` and `AGENTS.md` files as instructions, and disabling `read` is the only way to stop that.

The lookup starts in the directory of the file being read and continues through each parent directory up to the sandbox's working directory. An instruction file several levels above the file can therefore still load.

If the agent needs `read`, treat any repository, package or archive that someone outside your team can write as untrusted input, and check which tools and credentials the agent holds while it reads them.